Fetching the resource behind a Claude Managed Agents webhook takes an ID, and a session payload offers two candidates that look alike. In a `session.status_idled` event, the nested `data` object shows `session_01XYZ...` under both `id` and `session_id`. The generic one, `data.id`, is deprecated. Handlers should read the field that carries the resource's own name, which for a session is `data.session_id`. The same naming shows up for other resources: a `vault_credential.refresh_failed` event is handled through `data.vault_credential_id`.